**Removing the skills that ship with Claude Code**

*I want only my own skills. If I turn off the bundled ones, will I lose what's in `.claude/skills/` too?*

Your own skills stay. Setting `CLAUDE_CODE_DISABLE_BUNDLED_SKILLS` to `1` removes Claude Code's bundled skills and bundled workflows. Skills from installed plugins, from `.claude/skills/`, and from `.claude/commands/` are unaffected.

To apply it every time `claude` runs, add it under the `env` key in `~/.claude/settings.json`:

```json
{
  "env": {
    "CLAUDE_CODE_DISABLE_BUNDLED_SKILLS": "1"
  }
}
```

The `disableBundledSkills` setting is equivalent, so you can use either the setting or the variable.